**Which call sets shared video to 720p in the Zoom Video SDK for Web?**

Use `updateSharedVideoQuality` on the media stream, the object returned by `client.getMediaStream()`. It updates the quality of shared video and takes a `VideoQuality` value. For 720p, the value is `VideoQuality.Video_720P`, and the call is awaited:

```javascript
await stream.updateSharedVideoQuality(VideoQuality.Video_720P);
```

The screen-share guide in the partner-built Zoom plugin, part of the anthropics/knowledge-work-plugins repository, lists this call under share quality optimization. It appears next to `enableOptimizeForSharedVideo(true)`, a separate method that optimizes a screen share for video content such as movies and animations.